**Returning to a long conversation after a break**

Rosa, a backend developer, spends her mornings in one very long Claude Code terminal conversation. After an hour at lunch, her first message back had to reprocess the entire history.

Claude Code 2.1.299 (October 14, 2026) added idle compaction in the terminal for this case. A conversation of 200K+ tokens that is left idle for about 54 minutes is compacted before its one-hour prompt cache expires, so the next message doesn't reprocess it all.

Two controls adjust the feature, and both need v2.1.290 or later. The `CLAUDE_CODE_IDLE_COMPACT_MIN_TOKENS` environment variable changes the 200K-token minimum. If Rosa prefers that idle conversations stay uncompacted, this entry in settings.json turns the feature off:

```json
{
  "idleCompaction": false
}
```

She can run `claude --version` to check which version she has installed.